**The stderr text in my "Claude Code process exited with code 1" error looks cut off at the start. How can I see all of it? TypeScript SDK.**

That is expected. When the Claude Code CLI has written to stderr, the TypeScript Claude Agent SDK ends the `Claude Code process exited with code N` message with only the tail of that output. To capture the whole stream, pass a `stderr` callback in the query options.

While you're adjusting the error handling, account for a second wording. If the process was killed by a signal, the message reads `Claude Code process terminated by signal <name>`, in the same form. Code that matches only on "exited with code" will miss that case.